**Do I have to base64-encode my PDFs every time I send them to Claude?**

I've been stuffing PDFs into my messages as base64 strings because I assumed that was the only route on the Anthropic API. Is there anything else?

There is. The Files API on the Anthropic API is an alternative way to handle uploads. Rather than encoding an image or PDF as base64 data directly inside a message, you upload the file ahead of time and then refer to it in later messages. Inline base64 remains one option, but it is not the only one: with the Files API the file contents are sent in the upload step, and your messages carry a reference to the stored file.